**Questions and answers on regions and models for Claude in Amazon Bedrock**

*Which regions can use the global endpoint?*
Every one of the 27 AWS regions for Claude in Amazon Bedrock (`bedrock-mantle`) supports global, the endpoint type that routes dynamically across all available regions.

*Which models does global serve?*
Ten models are covered: Claude Haiku 4.5 and Claude Haiku 5.5, Claude Sonnet 5 and Claude Sonnet 5.5, Claude Opus 4.7, Claude Opus 4.8, Claude Opus 5 and Claude Opus 5.5, and Claude Fable 5 and Claude Fable 5.1.

*How do requests span several regions within one geography?*
An inference profile does that. The JP profile covers `ap-northeast-1` and `ap-northeast-3`, and the AU profile covers `ap-southeast-2` and `ap-southeast-4`. US takes in `ca-central-1`, `us-east-1`, `us-east-2`, `us-west-1` and `us-west-2`. EU has eight regions: `eu-west-1`, `eu-west-2`, `eu-west-3`, `eu-south-1`, `eu-south-2`, `eu-north-1`, `eu-central-1` and `eu-central-2`.

*Is every Asia Pacific region part of JP or AU?*
No. Seoul (`ap-northeast-2`), Mumbai (`ap-south-1`), Hyderabad (`ap-south-2`), Singapore (`ap-southeast-1`) and Jakarta (`ap-southeast-3`) offer only global.

*Where else is global the sole option?*
Five more regions are limited to it: Cape Town (`af-south-1`), Calgary (`ca-west-1`), Tel Aviv (`il-central-1`), UAE (`me-central-1`) and São Paulo (`sa-east-1`). The two Canadian regions therefore differ, because `ca-central-1` belongs to the US profile and `ca-west-1` belongs to none.